Tracking what happened to a file or folder and rearranging content are handled by eight tools: `file_activity`, `folder_activity`, `list_versions`, `rename`, `move`, `copy`, `create_upload_link` and `create_folder`. They are part of the tool list for the Voltn connector in the Claude marketplace, which gives Claude access to a user's space on Voltn, a European file sharing and collaboration platform.